An accounting firm keeps its Claude plugins in one marketplace and lets them all follow that marketplace's default. One plugin, a month-end checklist, needs its own firm-wide setting, and the developer does not want to touch the default for the others.

The Plugins API for Claude Enterprise organizations lets a plugin have an organization-wide installation setting, which controls who can use it. In the Python SDK, pass `"organization"` as the target:

```python
client = anthropic.Anthropic()

setting = client.organization.plugins.installation_settings.update(
    "organization",
    plugin_id="plugin_01Hq3vX8kZcN2mB7pR4tY9wL",
    installation_preference="required",
)

print(f"plugin_id: {setting.plugin_id}")
print(f"installation_preference: {setting.installation_preference}")
```

The returned setting carries `plugin_id` and `installation_preference`. The call needs an Enterprise Admin API key with `write:plugins`. Once the organization-wide value is set, the plugin stops inheriting its marketplace default. Removing the organization-wide setting later returns the plugin to that default.